**A counterparty sent us an NDA where basically everything counts as confidential. How does the NDA triage skill in Anthropic's Legal plugin suggest reining that in?**

The triage-nda skill treats this as an overbroad definition of confidential information. Its standard position is that confidential information should be limited to non-public information disclosed in connection with the stated purpose, with clear exclusions. Its redline approach, meaning the edit it proposes to the contract text, narrows the definition to information that is marked or identified as confidential, or that a reasonable person would understand to be confidential given the nature of the information and the circumstances of disclosure. The plugin assists with legal workflows but does not provide legal advice, so a qualified legal professional should review the suggested edit before you rely on it.